Kwame, who administers accounts for a nonprofit, approved a staff member's request for a connector that the organization had earlier blocked. The response was HTTP status 503, and he isn't sure whether the approval went through.

The error code in his response is `block_not_removed`, documented for Connector Request Blocks in Anthropic's beta organization API. It means the connector was enabled and the Connector Request approved, but its Connector Request Block (the organization's block on that directory connector) could not be removed. The `details` field holds a `BetaBlockNotRemovedErrorDetails` object with `error_code: "block_not_removed"`.

So the approval did succeed, and only the leftover block needs clearing. Kwame has two ways to finish: repeat the request, or delete the block himself:

```
DELETE /v1/organizations/connector_request_blocks/{directory_connector_id}
```